The `files audit` subcommand of `cma-server` matters after a database restore when the restored self-hosted Claude Managed Agents deployment uses the Files API. It produces a list of files whose contents are gone.

```bash
cma-server files audit
```

Run it the way the documentation in the new release's archive shows, even though the restored deployment runs the old release after a rollback. It belongs to the cleanup checklist that returns the deployment to service.